**Practice problems with solutions: CMEK automation on Claude Platform on AWS**

These problems concern customer-managed encryption keys (CMEK), where an AWS KMS key is attached to a workspace.

**Problem 1.** Your key policy is stored in `key-policy.json`. Write the AWS CLI command that creates the key.

*Solution.* Replace `<REGION>` with the key's region:

```bash
aws kms create-key --region <REGION> --description "Anthropic CMEK" --key-usage ENCRYPT_DECRYPT --policy file://key-policy.json
```

**Problem 2.** A colleague says that the remaining work requires clicking through the Claude Console. Is that right?

*Solution.* No. Both adding the key and attaching it can be scripted, using the endpoints named in the IAM actions documentation.

**Problem 3.** The policy restricts the key with this condition, and a workspace that doesn't exist yet must share the key. Give the order of operations.

```json
"StringEquals": {
  "kms:EncryptionContext:anthropic:compartment_uuid": ["<COMPARTMENT_UUID>"]
}
```

*Solution.* First create the workspace without the key, because its compartment ID and ARN come into existence only at creation. Next append the compartment ID to that array, keeping the workspaces that already use the key. If the policy also holds `aws:SourceArn` arrays of workspace ARNs, add the new ARN to each one. Attach the key last, remembering that the attachment is permanent.

**Problem 4.** The policy contains an error. At which step would you expect to notice it?

*Solution.* At attachment. That step checks the key by making one encrypt call and one decrypt call, and a policy problem shows up there, for instance as a KMS access error.

**Problem 5.** Where are calls to the key recorded?

*Solution.* CloudTrail records them, starting once the key takes effect.